# Troubleshooting: a new MCP tunnel passes no traffic

**Symptom.** The tunnel appears on the **MCP tunnels** page of the Claude Console, yet nothing reaches your MCP servers. You set it up with the manual flow, meaning **Set up programmatic access** was left off. (MCP tunnels on Claude Platform are in research preview.)

**Why it happens.** Creation alone opens no connection. Two conditions must both hold: the tunnel stack, which is the software you run inside your network, has dialed in with the tunnel token, and a certificate authority (CA) certificate is registered on the tunnel. In the manual flow, nothing does this work for you.

**Check in this order.**

1. *Is there a server to reach?* A tunnel forwards traffic to MCP servers and does not run them. Confirm that at least one is up in your private network.
2. *Does the stack have the tunnel token?* On the tunnel's detail page, click the eye icon next to **Token** to reveal it. Supply it to the stack as a secret, and handle it as one everywhere else.
3. *Is a CA certificate registered?* You generate this certificate yourself and add it in the **Certificates** section of the detail page. A tunnel without an active certificate cannot accept connections, and it stays out of the agent MCP server picker.
4. *Does the stack have the server certificate?* It is passed to the stack as a secret, alongside the token.

**Who can fix it.** Managing certificates requires the admin role in the organization. Someone with the developer role can look at the tunnel's details but cannot change them.